A data analyst, Solveig, built a dashboard with columns for network mode and package count for each new Claude environment. About a third of the rows are blank in those columns, and she assumes that her import is dropping data.

The import is working. In the Compliance API feed (`GET /v1/compliance/activities`), environment activities such as `environment_created` carry a `config` summary, and only the `anthropic_cloud` type, an environment hosted by Anthropic, summarizes settings. It gives the networking mode, the size of the host allowlist, the size and SHA-256 digest of the init script, and the counts of environment variables and packages.

The `byoc` type (self-hosted on the customer's infrastructure) and the `bridge` type (a machine the customer runs, such as a laptop) list only their `type` field:

```json
{"type": "byoc"}
```

Solveig marks the settings columns as not applicable for those two types.